**Tasks begin, but every command fails on a Windows PC**

An accountant starts a task in Claude Desktop on her company's Windows PC. It begins normally, and then each shell command that Claude runs fails. Advanced file analysis in Chat fails as well.

This pattern fits the banner **A Windows security policy is blocking Claude's workspace**. Claude Desktop shows it on Windows when a user-rights policy stops Claude's virtual machine from starting. Tasks still start on that device, but their shell commands fail, and advanced file analysis fails because it uses the same virtual machine. The banner appears in third-party (3P) installs and in standard (non-3P) installs.

To give IT something precise, she clicks the banner's **Copy details** button. It copies a description of the error that includes the code `0x80070569`. The fix is a policy change: the virtual machine's group needs the **Log on as a service** user right.